Roughly 30 minutes is how long the inference credential of a Claude Code self-hosted session (public beta, Team and Enterprise plans) remains usable if it leaks. Handle it as a bearer credential: keep it out of logs, off disk, and inside the session container, without counting on the organization's IP allowlist. Rotations reach the child over stdin ahead of expiry, and wrapper scripts that fail to keep stdin attached see just the first value. With a self-hosted Agent Proxy, the value works only through that proxy, except when the runner registers directly. This credential is `CLAUDE_CODE_OAUTH_TOKEN`.